Fatima has just become Primary Owner of her law firm's Claude Enterprise organization. The partners agreed that the technology committee should be able to reach people at Anthropic, and they left the setup to her. A group for the committee already exists in organization settings, which is required before she starts.

She configures Support contacts, the setting that decides who gets Anthropic's human support, in four steps:

1. Find the Support contacts section and toggle the feature on.
2. Select the groups whose members should receive human support, here the technology committee.
3. Check or uncheck Always include Admins and Owners to control whether the firm's Admins and Owners can reach human support.
4. Save the changes.

Anyone who isn't covered by those choices gets AI support.